An IT lead at a logistics company has already pinned Claude Code logins to the company's organization. She now learns that some engineers send their sessions through other cloud services, and she wants to decide which services company laptops may use at all.

The setting for this is `allowedProviders` in Claude Code's managed settings. It lists the services a managed machine may reach Claude through, for example the Anthropic API, Amazon Bedrock, or an LLM gateway. It needs Claude Code v2.1.285 or later.

Her existing keys answer a different question. `forceLoginMethod` and `forceLoginOrgUUID` control which account a session uses when it talks to Anthropic, while `allowedProviders` controls which service the machine goes through. The settings complement each other, so she keeps both login keys and adds the provider list, such as `"allowedProviders": ["anthropic", "bedrock"]`, beside them.